Lucia, a freelance copywriter, brainstormed slogans with Claude and posted the conversation on her blog to show her process. Weeks later she spotted a screenshot of it in someone else's social post. She had assumed the page's instruction to search engines would keep it from spreading.

Her post used a public link, which on Free, Pro, Max, and Ultra plans lets anyone holding it view a snapshot of a Claude chat. Whoever can view that page can also copy, screenshot, or repost what is in it. Third-party archive and scraping services may save their own copy as well.

The "noindex" instruction on each shared chat page tells search engines not to list that page in results. It does not govern copies saved by archive or scraping services, and reposts like the one Lucia found are outside Anthropic's control.